**Q: My manager wants something visible to show for the time I put into MCP. How does the project credit contributors?**

SEP-2148 (MCP Contributor Ladder, created 2026-01-15) lists five ways that the Model Context Protocol community recognizes contributors:

- contributor lists such as `MAINTAINERS.md`
- GitHub teams, which provide the appropriate access
- public acknowledgment in release notes
- speaking opportunities at community events
- badges on community platforms, if implemented

The badge item is conditional, so do not promise your manager a badge. SEP-2148 includes badges only with the qualifier "if implemented". The other four forms carry no such condition. For something you can point to, a contributor list entry or an acknowledgment in release notes is the most direct fit.